**Q: Ubuntu already has `unattended-upgrades`. Why not add our internal repo for the Claude Desktop offline package to it and skip writing a timer?**

Leave your repository out of `unattended-upgrades`. When one download fails, it skips Ubuntu's security updates too, so a failed download from your Claude Desktop repository would hold back security updates for the device.

Update the offline package with a separate job instead. Add your repository to the device's apt sources and run these four commands as root once a day, from a systemd timer or your management agent, running all of them even if one fails:

```bash
dpkg --configure -a
apt-get update
apt-get install -y --only-upgrade -o DPkg::Lock::Timeout=600 -o APT::Keep-Downloaded-Packages=false claude-desktop
apt-get clean
```